**Same Markdown shape, different meaning: agents and deployments in `ant apply`**

The Markdown body of a Managed Agents resource file means different things depending on the resource. In an agent file it is the system prompt. In the other Markdown-based kind, it is the message sent to start each run, while the frontmatter above it holds the resource's create body. A change to the run's opening instruction is therefore an edit to that body text, followed by a sync with `ant apply` from Anthropic's `ant` CLI (2.18.0 or later). This second kind is the deployment file, for example `deployments/nightly.md`.